**Picking a model, mode, view, or past session in Claude Desktop**

To choose a model in the Claude Desktop Code tab, or to switch it partway through a session, use the picker below the prompt box; in the Claude Code CLI that job belongs to `--model` or `ANTHROPIC_MODEL`. Returning to earlier work means clicking it in the sidebar or entering `/resume`, where a terminal user would pass `--resume` or `--continue`. The mode selector sets the permission mode and stands in for `--permission-mode`. Verbose view mode takes the place of `--verbose`.